**Core Maintainer requirements and appointment (SEP-2148)**

Core Maintainer candidates in the Model Context Protocol (MCP) project must meet four requirements under SEP-2148 (MCP Contributor Ladder, Final, created 2026-01-15): sustained contribution as Maintainer or in similar roles over at least 6 months, demonstrated judgment on complex project-wide decisions, trust and respect across organizational boundaries, and deep commitment to MCP's long-term success. Appointment comes either by nomination from a majority of Core Maintainers with approval by Lead Maintainers, or directly from Lead Maintainers. In evaluating candidates, Core Maintainers should consider whether the current composition represents the breadth of the ecosystem, including enterprise adopters deploying MCP in production domains.